**Quicker answers across two clouds**

During live matches, a sports broadcaster's research desk asks Claude Fable 5.2 for context that commentators need before the next play. Waiting is the main complaint. The tool runs on Google Cloud, and a sister channel runs a copy on Microsoft's platform.

The option to evaluate is fast mode. For Claude Fable 5.2, it is available in Messages API requests on these platforms:

* the Claude API
* Claude Models on Google Cloud (Anthropic managed)
* Claude Models on Google Cloud (Google managed)
* Claude in Microsoft Foundry

Either Google Cloud offering covers the main desk. The sister channel has two details to check: on Claude in Microsoft Foundry, fast mode applies to deployments hosted on Anthropic, and it has a separate model ID, `claude-fable-5-2-fast`. Claude Mythos 5.2 also offers fast mode in Messages API requests; check which platforms carry it for that model.